Someone in a team chat pasted a one-line Gradle dependency for Claude's Java library, but the beekeeping-supply shop's order system builds with Maven. Its developer has to translate that line before adding Claude-written shipping updates.

Maven takes the same three coordinates for the Anthropic Java SDK, each in its own tag of a `<dependency>` element. The `groupId` is `com.anthropic`, the `artifactId` is `anthropic-java`, and the `version` is `3.24.0`.

```xml
<dependency>
    <groupId>com.anthropic</groupId>
    <artifactId>anthropic-java</artifactId>
    <version>3.24.0</version>
</dependency>
```

This matches the Gradle form `implementation("com.anthropic:anthropic-java:3.24.0")` part for part. A project that calls Claude through a cloud platform needs a second artifact as well, for example `anthropic-java-foundry`, placed beside `anthropic-java` and carrying the same version number.